**Q: Claude Desktop says one of my connected folders moved and wants to keep it connected, but I never touched it. Should I just accept so my work continues?**

Click **Not now**. You aren't the only one who can change a folder's location: Claude itself is able to rename and move folders inside the folders you connect. So the prompt, shown by Claude Desktop on macOS 14 or later, can describe a change that you didn't make.

The rule is simple. If you didn't rename or move the folder yourself, and you didn't ask Claude to do it, decline. That session then won't use the folder until you connect it again.